**Q: I handle developer tooling at my company and read that Claude Code added enterprise managed settings in 2.0.68. As I understand it, we have to go through Anthropic to turn them on. Have I got that right?**

Yes, that matches how the feature was introduced. Claude Code 2.0.68 added support for enterprise managed settings, and the changelog entry for that version came with this instruction: "Contact your Anthropic account team to enable this feature." Support for the feature shipped in the 2.0.68 release, and the Anthropic account team is the contact that customers were told to use for enabling it.